**Under 2 MiB, version 2 or 3, public registry only**

Lockfile version 2 or 3, a size below 2 MiB, no Git conflict marks, and agreement with `package.json`: the Claude plugin directory expects all of these from the file that pins npm packages for a Verified organization's MCP server. Every package, even a development one, comes from the public npm registry and has one sha512 hash. A second lockfile, `workspaces`, `bundleDependencies`, `node_modules`, and settings files like `.npmrc` can't accompany it. That file is the committed `package-lock.json`.